An operations manager at a home care agency spends most mornings cleaning up whatever went wrong overnight, and she wants to know what actually changes for a team like hers once software takes over call-outs and restaffing. Anthropic's case study on Zingage, an AI agent platform for home-based care that uses Claude as its reasoning layer, addresses this. The change that Zingage's agency customers describe most consistently is an operational one: their teams stop firefighting and start planning. The mechanism is that Zingage works inside the agency's electronic medical record (EMR), reading caregiver profiles, updating schedules, writing shift notes and posting visit documentation. In one example, a caregiver called out at 1:45 AM, a replacement was confirmed by 3:36 AM, and staff arrived to find the problem already solved.